# Worked example: one extension moving through an MCP repository

This example traces an illustrative extension named `steering` through the `ext-tasks` repository under SEP-3392 (Extension Lifecycle, created 2026-09-25), the lifecycle for Model Context Protocol (MCP) extensions.

**Start as a prototype.** No SEP has been drafted yet, which is allowed. An Extension Maintainer, meaning a maintainer listed in `MAINTAINERS.md`, adds the file with Extension Maintainer approval only:

```
ext-tasks/
  specification/
    experimental/
      steering.md
    stable/
      tasks/
```

The alternative was an `experimental-ext-<name>` repository, which any Maintainer MAY create and which needs no stage directories. Here an Experimental extension sits beside a Stable one, because an `ext-<area>` repository MAY group related extensions at different stages.

**Add supporting files.** The team writes a schema and some examples. These MAY live outside the stage directories, as MAY SDK packages. Since they belong to `steering` alone, they SHOULD say so.

**Reach Beta.** After an Extensions Track SEP is accepted, the file moves to `specification/beta/steering.md`. Beta means that the Core Maintainers are willing to have implementers try the extension, so that real usage reveals what must change. The repository is still called `ext-tasks`, because its name carries no stage and a stage change never alters it.

**Leave Beta.** Three exits exist:

| Outcome | Directory |
| - | - |
| Advances to Stable | `specification/stable/` |
| Promoted to the core specification | `specification/archived/` |
| Archived | `specification/archived/` |

The last two rows share a directory. Finding `steering` under `specification/archived/` therefore means either that it was promoted to Core or that it has ended, and the path alone does not say which.